**Q: I'm cleaning up a Helm install of a Claude Platform MCP tunnel that someone else set up. Which Kubernetes Secrets do I delete?**

That depends on how the tunnel was provisioned. With programmatic access, the setup component created a single Secret named after the Helm release. Without programmatic access, the operator created two Secrets by hand: `mcp-tunnel-token` and `mcp-tunnel-cert`.

One command covers both cases for a release named `mcp-tunnel`, deleting whichever of them exist:

```bash
kubectl -n mcp-tunnel delete secret \
  mcp-tunnel mcp-tunnel-token mcp-tunnel-cert \
  --ignore-not-found
```

For MCP tunnels on Claude Platform (research preview), this is the final teardown step. Run it after you have stopped the tunnel stack and archived the tunnel in the Claude Console.